**Finding out which billing rules apply to a Claude Enterprise organization**

An administrator who is unsure whether a Claude Enterprise organization still follows legacy billing can settle it by reading the seat names. "Standard" and "Premium" point to the older seat-based plan. Chat alongside Chat + Claude Code points to the legacy usage-based seat types that came before the single Enterprise seat. The place to look for these labels is Organization settings > Organization and access.